An enterprise architect at a bank needs agents that can move between several platforms without forgetting how far a job has progressed, and he asks whether any major services firm is working on the plumbing for that. According to Anthropic's 2026 State of AI Agents report, Accenture's Center for Advanced AI was building infrastructure based on Model Context Protocol (MCP) to enable stateful, resilient AI communication. The features named were resumability, redelivery and direct LLM sampling. The work responds to a weakness Accenture identified in traditional stateless systems, which are optimized for scalability but lose context when disrupted. Accenture's stated goal is agents that work seamlessly across platforms while preserving progress and context. The report described the infrastructure as being built, not as finished.